`/product-legal:marketing-claims-review` is the command that invokes the marketing-claims-review skill, which belongs to the product-legal plugin in Anthropic's claude-for-legal repository and checks marketing copy for claims needing substantiation, reframing or cutting. Its argument hint is `[paste copy, or file path]`, so the copy to be reviewed follows the command either as pasted text or as a path to a file.

```
/product-legal:marketing-claims-review
[paste landing page copy]
```